**Claude Tag spend limit boxes: when they save**

Claude Tag's spend limits page, found in admin settings, has boxes for the organization-wide spend limit and the default spend limit. The Claude Code 2.1.292 release of October 6, 2026 changed when those two boxes save. A value is stored only after the admin presses Save or Enter, and clicking away from the box no longer saves it.